A contact from opposing counsel or a client's family member is logged as "third-party: [description]" rather than under the client's name. Alongside that party, a new entry notes the case ID, the student, the date and time (now, unless given), the length, such as "10 min call", and the direction, `in` when the client contacts the clinic and `out` when the clinic contacts the client. Medium is chosen from `call | email | text | letter | in-person | video | voicemail-left | voicemail-received`. These are inputs of `--add` in `/client-comms-log`, from the legal-clinic plugin in Anthropic's anthropics/claude-for-legal repository.